**Third-party names in 8D evidence**

A supplier's identity is often commercially sensitive and is sometimes protected by contract, so an evidence line such as "LOT-77219 from Example Steel" is rewritten as "the implicated material lot" in the version of an 8D report prepared for a customer. Any name, part, program or order belonging to a different customer is taken out of the evidence too. These two removals are part of the redaction pass in root-cause-capa, a skill in Anthropic's Claude for Manufacturing plugin.